**I keep a bunch of .pyi stubs next to my regular Python modules. I assume the Pyright LSP plugin for Claude Code only looks at .py files and I'd be on my own for the stubs?**

That assumption is mistaken. The Pyright LSP plugin, which brings Microsoft's Pyright type checker into Claude Code, supports both file types: ordinary `.py` files and `.pyi` stub files. Your stubs fall within what it handles.

Across those files the plugin provides three things: real-time type checking, error detection and code intelligence. Its listing in the Claude marketplace says this applies to Python projects of any size, so the same plugin covers a small script folder and a much larger project.